**Q: Sample prompts for the Teamtailor plugin?**

The Teamtailor plugin's listing in the Claude marketplace suggests five typical things to ask about your recruitment data:

- "Which jobs are actively hiring right now?"
- "Show the hiring pipeline for the Backend Engineer role"
- "Summarize the candidates in the interview stage"
- "Who applied this week?"
- "Move Anna to the next stage and tag her as top-candidate"

The first four retrieve or summarize information about jobs, pipelines, candidates and recent applicants. The last one asks the plugin to act, advancing a candidate to the next pipeline stage and adding a tag in the same request.